**My work mail is on Exchange and my personal mail is on iCloud. Am I right that the Spark plugin isn't limited to Gmail?**

You're right. The Spark plugin can give Claude access to any Spark email account, and its listing names Gmail, Outlook, Exchange, iCloud, Yahoo and IMAP accounts specifically. Both your Exchange account and your iCloud account fall within that list. Each account has its own access level, read-only, triage or send, set in Spark Desktop > Settings > AI Agents, so your work and personal mail can be given different permissions.